**Runbook: morning check for overnight scheduled runs in Claude Managed Agents**

This runbook is for an on-call engineer whose team starts sessions on a schedule with Claude Managed Agents, which is in beta (header `managed-agents-2026-04-01`). A webhook is a notification that the platform delivers to your receiver when something happens.

**Standing setup.** Subscribe to the webhooks that signal a need for attention, and have the receiver verify the signature on every delivery.

**1. Did the runs start?** Look for `deployment_run.failed` and `deployment.paused`. These two webhooks report scheduled runs that failed to start a session.

**2. Are the credentials healthy?** A `vault_credential.refresh_failed` delivery means that an MCP OAuth credential could not refresh.

**3. Did any session hit a limit or end?** `session.budget_reached` reports a session that reached its budget, and `session.status_terminated` reports one that terminated.

**4. What did the agent do?** For any session named in step 3, open the Claude Console session viewer, which shows what the agent did in that session.

**5. What might the webhooks have missed?** A quiet log does not prove a quiet night, because a delivery can be missed. The team therefore also runs a scheduled job that lists sessions and checks the idle ones. Confirm that the job ran and read its results. If the agents use async tools, with which a tool call can wait for an answer while the session keeps its `running` status, confirm that the job also checked `running` sessions for calls that wait on you.